# Questions Teachers Ask About Claude for Teachers

**What does it cost, and who qualifies?**
Verified US K-12 educators can use Claude for Teachers, Anthropic's product for classroom teachers, for free.

**If I give Claude a folder of class data, what do I get back?**
Two items come back: a class report and a lesson. The lesson is differentiated, which means each group of students is given the personalized work that group needs.

**Does that lesson go straight to my students?**
The decision stays with you. Claude for Teachers prepares the report and the lesson, and the teacher chooses what reaches the classroom.

**How does Claude know what happened in my lesson when it coaches me?**
In a scheduled coaching routine, Claude reads the day's lesson from your TeachFX recording. That recording is the material its feedback is based on.

**What kind of feedback does the routine give?**
It covers two points about the lesson you taught: what worked, and what you should adjust.

**Are the class report and the coaching the same thing?**
They come from different inputs. The class report and differentiated lesson are built from class data such as scores, attendance and grouping notes. The coaching is drawn from the recorded lesson and addresses your teaching.